**Cookbook recipe for a Claude moderation implementation**

The Claude Cookbook's content moderation recipe, at https://platform.claude.com/cookbook/misc-building-moderation-filter, shows an example content moderation implementation that uses Claude. It is the place to look when learning how such a system can be built. Moderating interactions with Claude itself is a different topic, and Anthropic covers it separately under the title "Mitigate jailbreaks and prompt injections".